A workspace on Claude Platform on AWS receives its compartment ID and its ARN when it is created. That fixes the sequence for extending a CMEK (customer-managed encryption keys) key to a new workspace when the AWS KMS key policy names specific workspaces: the workspace is made first with no key, the policy is edited second, and the key is attached last. During the edit, update whichever lists are present. The workspace ARN belongs in each `aws:SourceArn` array, and the compartment ID belongs in the `StringEquals` entry.